Support staff at a farm irrigation company keep asking the Go developer where they can look at what last night's agent did. His answer so far has been a log file full of pasted output.

Claude Managed Agents gives every session a trace page. Once `client.Beta.Sessions.New` returns in the Go SDK, the session's `ID` and `Status` can be printed, and the ID completes the trace address:

```go
fmt.Printf("Session ID: %s, status: %s\n", session.ID, session.Status)
fmt.Printf("Trace: https://platform.claude.com/workspaces/default/agents/sessions/%s\n", session.ID)
```

One part of that URL depends on the API key. The `default` segment is correct only when the key belongs to the Default workspace. If the irrigation team's key lives in another workspace, the developer puts that workspace's ID where `default` stands before sending the link to support.